Publishing updated documentation to a team's wiki, and searching for existing component documentation and usage guidelines, both require a connected knowledge base. Auditing naming, variants and token usage directly in Figma, along with pulling component properties and layer structure for documentation, requires a connected design tool. These conditional steps are what the design-system skill in Anthropic's Design plugin directs Claude to take when the matching connector is present.